A solutions architect is shortlisting vendors so that a publishing group can manage Model Context Protocol (MCP) server access from its company login system. He needs to know who covers which half of the job.

The MCP Enterprise-Managed Authorization extension has two halves: an identity provider issues an ID-JAG (Identity Assertion JWT Authorization Grant), and an authorization server accepts it and returns an access token. Athenz, Descope, Janssen Project, Okta, Ping Identity and ThunderID have documented support for both issuing and accepting. Auth0, AuthPlane, Keycloak, Scalekit, Stytch and WorkOS AuthKit are documented only for accepting. Among those six, Auth0, Scalekit and WorkOS AuthKit are in early access, and Keycloak is experimental.

This list is not comprehensive. It records documented support only, so a missing product or an unlisted role does not mean that the role is unsupported. He checks with vendors before ruling anyone out.